**What does `Cannot switch renderers in this session` mean in Claude Code?**

It means your session has a restriction that Claude Code can't hand to the restarted process. Switching to fullscreen rendering (a research preview) with `/tui fullscreen` involves a relaunch, and Claude Code declines that relaunch when such a restriction exists. Restrictions of this kind include:

- a `--system-prompt` replacement
- a `--tools` allowlist
- `--setting-sources`
- deny or ask rules that a hook or an SDK permission update added for this session only

The message comes with the specific reasons, so you can see which one applies. When it appears, the renderer stays as it was and nothing is saved.